A system administrator keeps specific builds of two helper programs in a tools directory on her Linux servers and wants the sandbox to use exactly those copies, whatever else the shell might find first.

Anthropic Sandbox Runtime (srt) offers two Linux-only options for this. `bwrapPath` is the absolute path to the `bwrap` (bubblewrap) binary, the sandboxing primitive srt uses on Linux, and `socatPath` is the absolute path to the `socat` binary. Each one is used instead of resolving the program on `PATH`.

```json
"bwrapPath": "/opt/tools/bin/bwrap",
"socatPath": "/opt/tools/bin/socat"
```

The same rule applies to both: a path that is not executable is a dependency error, and no `PATH` lookup is tried after it. A typo in either path therefore fails outright instead of falling back to another installed copy.